**Q: What does JSON-RPC error -32602 mean when it comes from an MCP server? Is the server broken?**

It points at the request's parameters, not at a server fault. In Model Context Protocol (MCP) 2026-07-28, code `-32602` belongs to `InvalidParamsError`, a JSON-RPC error indicating that the method parameters are invalid or malformed. MCP returns it in various contexts when request parameters fail validation.

```ts
interface InvalidParamsError {
  message: string;
  data?: unknown;
  code: -32602;
}
```

The `message` gives a short description, such as `"Unknown tool: invalid_tool_name"` or `"Invalid cursor"`, so read it and check the `params` that your client sent. An unexpected condition inside the receiver has a separate code, `-32603` (`InternalError`).